An `inference_geo` pin on a Claude Managed Agents agent (beta), which fixes the geography serving its model requests, is validated against the workspace's residency policy at three points. The first is when the agent is saved. The second is when a session is created from that agent. The third recurs: every turn the session serves is checked again, so passing validation once does not settle it for the life of the agent or session.